**Which env vars does federated Admin API access need?**

*Our `org:admin` federation rule exists in the Claude Console. What do I set in CI, and do I write the token exchange myself?*

You don't write the exchange. For workload identity federation against Anthropic's Admin API, export these:

```bash
export ANTHROPIC_FEDERATION_RULE_ID=fdrl_...       # the org:admin rule
export ANTHROPIC_ORGANIZATION_ID=<org-uuid>
export ANTHROPIC_SERVICE_ACCOUNT_ID=svac_...       # optional
export ANTHROPIC_IDENTITY_TOKEN_FILE=/path/to/jwt  # or ANTHROPIC_IDENTITY_TOKEN
```

The service account ID is optional and names the account that the rule targets. The JWT can come from a file path or from `ANTHROPIC_IDENTITY_TOKEN`. Then construct the SDK client without arguments. The SDK or `ant` CLI trades the JWT for an access token automatically and refreshes before expiry. A JWT with a `jti` claim is accepted once by default, so supply a fresh one for each new process and refresh.